# Support Thread: Can Batched Claude Requests Search the Web?

**Question from a developer:**

We profile about 8,000 companies each week. Each Messages API request uses web search and web fetch, some analyze figures with code execution, and a few include a logo image. Our current client streams every response. We run on Claude Platform on AWS. Can this move to the Message Batches API, and do we need one batch per request type?

**Reply:**

It can move. The Message Batches API, which processes Messages requests asynchronously in bulk, is stable on Claude Platform on AWS, as it is on the Claude API and on Claude Models on Google Cloud (Anthropic managed). All active Claude models support it, so if your model is active you do not need to switch.

Your tools carry over. Tool use is supported in batches, and that includes each server tool: web search, web fetch, code execution, MCP connectors, advisor and tool search. The exception is async tools. If any request includes the `wait_20261101` tool or sets `status` on a `tool_result` block, remove it, since either one returns a validation error.

One batch is enough for the variety you describe. Requests in a batch are handled independently, so the logo requests (vision) can sit beside text-only ones, and you could add system messages, multi-turn conversations or extended thinking to any of them.

The streaming client is the part to change. Drop this setting from every request:

```json
{ "stream": true }
```

A batch delivers its results as one file, not a stream, so a request carrying that setting fails validation.